Whether an MCP server must tell the client how to cache a result depends on the operation and on the result type. Under the 2026-07-28 Model Context Protocol specification, an interim `resultType: "input_required"` result from a multi round-trip request cannot be cached, so it comes without hints. A finished answer marked `resultType: "complete"` is different: when it answers `resources/read`, `resources/templates/list`, `resources/list`, `prompts/list`, `tools/list` or `server/discover`, the server MUST attach caching hints.